**The redacted content test string for Claude extended thinking**

A special test string exists that forces Claude to return redacted content, meaning thinking that arrives encrypted in a `redactedContent` field instead of as readable text. It is useful for developers building applications on Amazon Bedrock that handle extended thinking. Such applications should be tested in two scenarios, normal reasoning content and redacted content, and the test string makes it possible to check that the code handles both properly.